**How far spend can go past a Managed Agents session budget**

A session budget in Claude Managed Agents (beta) is a bound on new work, not an exact stopping point. Model spend beyond the cap is at most the cost of one model request for each thread. The tool calls in that request's response still run, and their web searches and running time count toward list cost, the session's total at public list rates. The cap should be sized with this margin in mind.